**I destroyed our `anthropic_beta_claude_tag_slack_workspace` resource and the old instructions are still there in claude.ai. Did the destroy fail?**

It did what it's meant to do. Destroying the Claude Tag workspace resource only ends Terraform's management, and the Slack workspace keeps its settings. Clearing them takes an apply while the resource still exists, before the destroy:

```hcl
settings = {}
```

That apply clears `enabled`, `instructions`, `model`, `environment_id` and `guest_policy`, and the stored values can't be recovered. It can turn Claude on or off across the whole workspace. It also fails with `runner_pool_restricted` if the workspace stores a restricted runner pool. The Claude Tag API is in beta, for Claude Enterprise organizations only.